**Q: In the Zoom plugin's TypeScript token broker, the cached token is dropped a bit before it actually expires, right? About a minute early?**

Right, the margin is 60 seconds. `TokenBroker`, the access token cache in the Zoom plugin's "Meeting + Webhooks + OAuth Refresh Orchestration" guide, starts `getToken()` like this:

```ts
const now = Date.now();
if (this.state.accessToken && now < this.state.expiresAt - 60_000) {
  return this.state.accessToken;
}
```

Two conditions must both hold for the cached value to come back: a token exists, and the current time is more than 60_000 ms ahead of `expiresAt`. If there is no token, or the final minute has begun, `getToken()` either starts a refresh or joins one that is already running.